`disableWorkflows` is a Boolean Claude Code setting that defaults to `false` and can go in any settings file: user, project, local, or managed. Setting it to `true` turns off dynamic workflows and the bundled workflow commands for everyone those settings reach, such as a whole organization through managed settings.

```json
{
  "disableWorkflows": true
}
```

A value of `false` is equivalent to leaving the key out. Whether workflows are on is then decided by `enableWorkflows` and the default for your plan.